Zoom Rivet, the Node.js server framework for Zoom integrations, handles events and API calls in steps three and four of the lifecycle pattern given by the Zoom plugin's `rivet-sdk` skill for Claude. Event handlers are registered with `webEventConsumer.event(...)` or with shortcuts, and API calls are implemented through `client.endpoints.*`.

```text
webEventConsumer.event(...)   register event handlers (or shortcuts)
client.endpoints.*            implement API calls
```